"Chat and Cowork unified" is the reporting line for the new unified Claude experience on Enterprise plans. Once a member has access to that experience, the line collects their chats, their cloud sessions, and their use of the Cowork desktop app, which would otherwise be filed under Chat or Cowork. Only the place where usage is filed changes; how it's counted and billed stays the same. Other products, such as Claude Code and Claude in Chrome, are still reported on their own lines.